A legal operations manager tidying an assessment for circulation finds the bracketed labels after each citation cluttered and considers deleting them or replacing them all with one note.

The aia-generation skill in Anthropic's ai-governance-legal plugin instructs that these tags never be stripped or collapsed. Citations retrieved by a tool keep their source tag: `[Westlaw]`, `[EUR-Lex]`, `[regulator site]`, or the MCP tool name. Web-search citations stay `[web search — verify]`, and citations the user supplied stay `[user provided]`. Model-knowledge citations carry `[settled]`, `[verify]` or `[verify-pinpoint]`.

The skill explains that the tiering surfaces the real verification work, and that "a reader who verifies everything verifies nothing." A single merged label would hide which citations came from a research tool and which need checking.